**Which `.env` variable disables dynamic workflows on self-hosted Claude Managed Agents? And does it kill whatever is running?**

The setting doesn't go in `.env`. Add it to the YAML settings file and apply the change:

```yaml
workflows:
  enabled: false
```

That turns off dynamic workflows, the beta feature where the server runs agent-written scripts in the background. Runs that are already open keep going until they finish or you end each one with the `end-run` argument of `cma-server sched`. Beforehand, have owners of `multiagent_20261001` agents turn workflows off, because sessions can't start with agents that still have them.